A progress-bar widget in a hotel group's admin portal shows how much of their Claude Enterprise allowance each employee has used. It crashes on two kinds of rows: some have no cap value, and others cause a division by zero.

Both values have defined meanings in rows from `GET /v1/organizations/spend_limits/effective` in the Spend Limits API, which returns the cap that applies to each member:

- An `amount` of `null` means unlimited, so there is no cap to compare against.
- An `amount` of `"0"` means included usage only. When checking who is near their cap, treat that member as already at-limit.

The widget should handle these cases first and compute `period_to_date_spend / amount` only for positive caps. Merging `null` and `"0"` would mislabel people. The endpoint needs an Enterprise Admin API key with `read:spend_limits` and is available only to Claude Enterprise organizations.